Narrowing by time and narrowing by project call for different parameters when fetching remote sessions. To poll for sessions with new activity, possible since December 3, 2026, a request sets `order_by=updated_at` along with `updated_at.gt` or `updated_at.gte`. To get the sessions of particular projects, possible since November 30, 2026, a request uses `project_ids[]`, which accepts IDs only from the new projects experience (in beta for Claude Enterprise organizations). Both options belong to the Compliance API's remote session list.